The solar panel example in Anthropic's "Building with the Claude API" course shows what a clear prompt to Claude looks like. Its vague version reads: "I need to know about those things people put on their roofs that use sun - those solar panel things, I think they're called." The better version reads: "Write three paragraphs about how solar panels work." The rewrite uses simple language and states exactly what Claude should produce.